**How to use the VS Code additions from Claude Code 2.1.280**

Claude Code 2.1.280 (September 22, 2026) gave the VS Code extension several dialogs and typed commands, meaning commands entered in the chat box.

1. **Check the session.** Type `/status`. The Status dialog lists the session's version, account, model and server details.
2. **Review the sandbox.** Type `/sandbox` or use the panel menu. The Sandbox dialog covers the sandbox mode, the unsandboxed fallback and excluded commands.
3. **Check Claude in Chrome.** Type `/chrome` or use the panel menu. This dialog has the extension status, the install, reconnect and permissions pages, and the enabled-by-default setting.
4. **Choose skills.** Type `/skills` to open the Slash commands dialog. The release added each skill's source, token estimate and on/off state there, and a click changes the state.
5. **Plan the work.** Type `/plan`, which switches to plan mode, sends a first planning prompt, or shows the session's plan.
6. **Keep a copy.** Type `/export` to use Export conversation, which copies or saves the conversation as plain text.

Pasting into the VS Code chat box changed in the same release. A paste over 800 characters, or one with over 2 line breaks, began to be marked so that Claude can tell it apart from what you typed. A long stack trace pasted under a typed question is one example. The extension also started removing invisible Unicode formatting and tag characters. For pasted text it shows a notice when it does so, and it strips those characters from anything else before the prompt is sent.